On a coding-practice site, a developer pastes "answer with Python examples" in front of every student question, mixing the site's standing rules with the student's words.

The Claude API has a separate place for such instructions: the system prompt. In the Anthropic Python SDK it is the top-level `system` parameter of `client.messages.create`, beside `messages`:

```python
import anthropic

client = anthropic.Anthropic()
response = client.messages.create(
    model="claude-opus-5-6",
    max_tokens=16000,
    system="You are a helpful coding assistant. Always provide examples in Python.",
    messages=[{"role": "user", "content": "How do I read a JSON file?"}]
)
```

The student's question now stands alone in the user message. Besides a string, `system` accepts a list of text blocks. With the prompt text in a variable `STABLE_SYSTEM`, that form carries a `cache_control` marker for prompt caching, which caches context to reduce costs:

```python
system=[{"type": "text", "text": STABLE_SYSTEM, "cache_control": {"type": "ephemeral"}}]
```